The laptops on the shop floor of a machine-parts plant sit on a closed network segment. They can't reach the company's git server or any HTTPS file host, yet Rosalind, the plant's IT administrator, wants every technician to have the same in-house add-on for Claude Desktop on 3P.

The organization plugins directory, named `org-plugins/`, fits this case. It is a system-wide folder on each device, and Claude Desktop loads plugins from it. Rosalind copies the plugin's folder into `org-plugins/` on each laptop, so the devices don't need a git server or a file host to get it.

This route is intended for devices that lack such access. For most deployments, including the plant's office computers that can reach the git server, a plugin marketplace is the recommended way to distribute plugins.